**Will the old or new GitLab access token show up in the compliance log after a rotation?**

No. The `gitlab_configuration_updated` activity in the Claude Compliance API (`GET /v1/compliance/activities`), which tracks an organization admin's edits to a self-managed GitLab configuration, never stores secret credentials. It notes only whether they were replaced. The optional boolean `access_token_updated` tells you whether the access token was swapped in that update, and the activity also has an optional boolean `custom_ca_certificate_updated`. You may see `hostname` on the same event, but that doesn't signal a change: the GitLab instance's hostname is immutable and appears purely for context.